The agent for an aquarium care app was saved without complaint, so the developer skipped error handling for its web settings. Later, a session stops before its first lookup and sits waiting instead of trying again.

Acceptance at save time is not permanent in Claude Managed Agents (beta, header `managed-agents-2026-04-01`). The API validates `web_search` and `web_fetch` settings such as `allowed_domains` when an agent is created or updated, and when a session that supplies `tools` is created or updated. The session then checks the configuration once more when it first initializes the tool. If an earlier accepted setting is no longer valid, the session emits a `session.error` event and returns to `idle`. It does not retry.

The app should watch for `session.error`. To resume, the developer corrects the session's tools, updates the agent too, and sends a new `user.message`.